**Q: Same key, same code, and the Safety Cases API suddenly says 403. The only recent change is that we joined a parent organization. Should I wait for it to clear up?**

Replace the key instead. On Claude Platform, Console Admin API keys created before your organization joined a parent organization lose their access to the Safety Cases API (beta), and a 403 is the symptom.

Have an organization admin create another Console Admin API key. There are no scopes to pick. Set `ANTHROPIC_ADMIN_KEY` to the new key and list Safety Cases: a 200 response confirms that it can list them, even if nothing is in the list.

The replacement key reaches only your own organization's Safety Cases, despite the new parent. Delete any older admin keys that you no longer need.